Once a week by default, a report of upcoming contract cancel-by deadlines gets posted to a team channel. The destination is whichever channel the commercial-legal plugin's CLAUDE.md config file names under `## House style` as the place where work product goes. The report is Mode 2 of the renewal-tracker skill, run on a schedule by the renewal-watcher agent, which treats it as its primary output. Both agent and skill belong to that plugin in Anthropic's claude-for-legal GitHub repository.